Every abbreviation that appears in a drafted clinical study protocol is meant to be collected into one alphabetical list, laid out as "Abbreviation | Full Term" and sized at about 30 lines. That requirement comes from subsection 10.14 of `04-protocol-operations.md`, the Step 4 file of the clinical trial protocol skill in Anthropic's life-sciences repository on GitHub. Sample entries are provided there, running from AE (Adverse Event) to WOCBP (Women of Childbearing Potential), yet they serve only as examples: Claude is directed to build the full list around the particular protocol.